The compile step in Claude structured outputs turns a request's JSON output schema into compiled form, and the Claude API finishes it before Claude runs. With a large schema, this step can add latency to the request. Compilation follows every change to the schema, including one as small as a reworded `description`. An identical schema is not exempt either, since the API can compile the same schema more than once.